Anthropic's AI-native SDLC playbook (August 21, 2026) measures recurring codebase scans, such as those run by Claude Security, with two leading and two lagging indicators. The leading ones are the share of connected repositories on a schedule and the time from a finding being reported to its patch entering the PR review gate. The lagging ones are vulnerabilities found by the scheduled scan set against those found in production or by external report, and the trend in findings per scan on repositories scanned several times, which should fall as fixes and evals accumulate.